Two jobs are covered by two included components in one Claude marketplace plugin for QuickBooks development. Connecting Claude Code or Codex to the Intuit Developer Platform falls to `connect-to-intuit-developer-platform`, while building or integrating QuickBooks through that platform falls to `build-quickbooks-app`. These two are the components that the listing shows as included in the Intuit Developer plugin.